A content designer who writes brand voice guidelines is unsure how an automated support agent should sound when a customer arrives furious. Mirroring the customer's mood might feel human, while a steady voice might calm things down, and she wants to read real drafts of both.

She can run that comparison in the customer-support breakout of Anthropic's agent-sdk-workshop repository, an exercise in building a tier-1 support agent. Tone calibration is one of the suggested things to tune in the system prompt, the instructions that steer the agent. The two example wordings are "Match the customer's energy" and "always professional regardless of customer tone". She puts one in the prompt, runs a ticket, then swaps in the other and repeats. The queue offers contrasting material: T-1050 is an angry billing complaint, and T-1049 is a simple self-serve question.